Amara is refactoring a data pipeline, and Claude Code will read forty files in one folder that has its own `AGENTS.md`. She worries that the same instructions will be pasted in forty times.

The built-in agents-md mod attaches a subdirectory's `AGENTS.md` after a `Read` only when three conditions hold. The file has not yet been given to that agent loop. It is not already among the context's instruction files, compared by path or, for a project file, by text. It is not claimed by a `CLAUDE.md` of the same directory, nor imported by one.

Each file is therefore attached once per loop and conversation. The context's recomputation after a compaction or `/clear` starts the count over, so Amara will see the file again at the next `Read` under that folder. This applies in the modes `claude-md-or-agents-md` and `claude-md-and-agents-md`.